Before she blocks out time on eight engineers' calendars, Hannah, an engineering manager at a logistics company, wants to know what a training session on AI coding would actually get through.

For Anthropic's "Claude Code: Foundations" webinar, the agenda has three parts, all within one hour. The session first goes "from a cold install to a fixed bug," meaning it starts with nothing set up and ends that stretch with a defect repaired. It then turns to teaching Claude the rules of a codebase. Finally, it shows how teams scale a single agent into a fleet.

Hannah can map those parts to her own questions: how a newcomer gets started with Claude Code, how the tool learns her team's conventions, and what usage looks like beyond one developer with one agent.